`autoModeRules` and the Beta key `sshHostSandboxUnavailable`, new in Claude Desktop v6.28899.2 (2026-11-19), were to be set on a Claude apps gateway under exactly those names, inside a policy's `desktop:` block. The gateway's version matters. Gateways before version 2.1.295 won't start with either key in that block. Later gateways start, warn that they can't check the key, and send it on as written.